Omar develops a platform that keeps a profile for each of its end users through the Claude API. He wants to list only the profiles with a given enforcement status, and so far he has maintained that information in a side table of his own.

The beta user profiles resource in the Anthropic Python SDK fits, starting with version 2.18.0 (2026-12-07). In that release the resource stopped sending a beta value by default and took on the same fields as the generally available resource, plus `policy_attestations`. It kept the enrollment URL method.

The release added `policy_attestations`, `programs`, `enforcement_status` and `enforcement_actions`, eligibility list methods (list, retrieve and download), and a filter on enforcement status when listing. Omar uses that filter for his list and reads `enforcement_status` and `enforcement_actions` on the profiles it returns.